**Non-User Privacy Policy**

The Non-User Privacy Policy is the Anthropic document that was previously titled the Notice on Model Training. Anthropic both updated the notice and gave it the new name as part of the Privacy Policy changes announced for September 28, 2025. The effective date of those changes was later moved to October 8, 2025.